A procurement specialist wants the latest wording on "fees" in an amended vendor contract but does not know what the drafters called that clause.

The amendment-history skill in the commercial-legal plugin of Anthropic's claude-for-legal repository maps everyday terms to contract provisions:

- "indemnity" / "indemnification": indemnification section
- "liability" / "liability cap": limitation of liability
- "termination": term and termination
- "data" / "privacy" / "DPA": data protection provisions
- "IP" / "intellectual property": IP ownership and licenses
- "price" / "fees" / "payment": payment terms
- "auto-renewal" / "renewal": renewal mechanics

His word therefore leads to the payment terms. When a term is ambiguous and maps to more than one provision, the skill tells Claude to list the candidates and ask: "I found [N] provisions related to [term] — [list them]. Which one?"